A Ruby service at a concert-venue company raises `NotImplementedError` when it tries to create a per-user record on Claude Models on Google Cloud (Anthropic managed). A sibling service in PHP fails on the same task in a different way.

Both are calling user profiles with outdated SDK clients. Ruby before 2.3.0 raises `NotImplementedError`. PHP before 1.3.0 sends the calls to the workspace URL, a fault shared by Python before 2.3.0, TypeScript `@anthropic-ai/google-cloud-sdk` before 1.1.1, Java before 3.3.0 and C# `Anthropic.GoogleCloud` before 1.0.1. Go before 2.3.0 has only `client.Beta.UserProfiles`.

The fix is to move each service to the latest SDK client, or to call the organization-level base URL. User profiles on this platform then support create, retrieve, list and update; the docs don't list delete.